`claude --resume` is the Claude Code CLI command that picks up a conversation begun in the chat panel of the Claude Code VS Code extension. Run it in the folder where the conversation was started, then select that conversation. This works because the extension and the CLI share conversation history. The `claude` command comes from the standalone CLI, since the extension's own copy of Claude Code doesn't add it to the terminal.

```bash
claude --resume
```